Every rejection from a restaurant group's prompt checker ends with the same pasted sentence about where to request an exception. When that address changes, the developer has to edit code. He also keeps a spreadsheet of rejections.

Inference hooks for Claude Enterprise split the message into two parts. On a `deny` verdict the request is rejected and the user sees a blocked-by-policy message. It opens with the per-request reason that the AI security server (the group's HTTPS checking service) put in the verdict's `deny_reason` field. A standing message that administrators configure follows it, and the exception address belongs there. If administrators haven't configured one, a built-in default directs the user to contact them.

Each denial is also recorded in the organization's Activity Feed, which gives him a record of rejections beyond the spreadsheet.